When a Claude API response ends with the stop reason `tool_use`, a developer can count on a valid tool `name` (one of the provided tools or a server tool) and on an `input` that strictly matches `input_schema`, provided the tool was defined with `strict: true`. These two promises belong to strict tool use. Their condition is the `tool_use` stop reason, so check it before relying on them.